An insurance-claims portal shows each claim submission as one tidy trace in its observability platform, yet the Claude steps turn up as unrelated traces that nobody can match to a claim. This is the default behavior: the OpenTelemetry spans that the Claude API emits for model requests and tool uses sit in traces of their own. To nest them under the portal's spans, the application sends its trace context in the W3C `traceparent` header, which the Claude API reads on every request. With the Anthropic SDK, you set up SDK tracing and call the SDK inside your own span, and the SDK writes the header. Other HTTP clients copy the current span's context into the request headers themselves. Watch the header's sampled flag: when it is off, the API emits neither the request's span nor the spans under it.